**Troubleshooting: a Salesforce in Claude setup has stalled**

Salesforce in Claude is a beta plugin for paid Claude plans, limited to organizations that Salesforce approves. Setup is a sequence of three steps: a Salesforce admin requests access, a Claude admin enables the plugin for the organization, and members then turn it on. When progress stops, find the earliest step that is unfinished.

**No one knows whether the organization qualifies.** Confirm that it has access to the latest Sales Cloud enterprise edition, which the beta requires.

**The person doing the Claude step lacks the right role.** Choosing the installation preference and configuring the Salesforce MCP (Model Context Protocol) connector both call for a Primary Owner or Owner of the Claude organization. Hand the step to someone in one of those roles.

**The Owner has no values for the connector form.** Those values originate in Salesforce. The Salesforce admin first switches on the Salesforce MCP server using Salesforce's setup guide, then passes along the External Client App's consumer key and consumer secret.

**The Owner is unsure which value goes in which field.** Under Organization settings > Connectors, select "Salesforce (Beta)". The OAuth client ID field takes the consumer key, and the OAuth client secret field takes the consumer secret. Save after entering both.

**Members want to start before the admins are done.** Member activation comes last. It follows the access request and the Claude admin's work, which includes both the installation preference and the connector.